**The five Countersignatory tools compared**

Countersignatory is a Claude marketplace plugin through which software buys a human judgment at a published price. It comes with five tools.

| Tool | Purpose |
|---|---|
| `countersignatory_quote` | Prices a task |
| `countersignatory_register_interest` | Records demand for markets not yet live |
| `countersignatory_spot_index` | Shows the going rate for every market |
| `countersignatory_place_order` | Creates an unpaid order |
| `countersignatory_get_order` | Returns an order's status and answer |

Two of the tools deal with price, and they differ in scope. `countersignatory_quote` prices a task and is both free and read-only. `countersignatory_spot_index` covers all markets, and alongside each going rate it shows urgency multipliers, the derivation of each price, and the published wage floor for responders (the humans who answer), which is $0.25 net per active minute.

A second contrast is between buying and expressing interest. Some Countersignatory markets are not yet live: Consensus of 3 or 5, named-expert Countersign, and notarisation. An agent can obtain a quote for these, but it cannot buy them. For such markets the relevant tool is `countersignatory_register_interest`, which records that demand exists.

Access is the same for pricing and for ordering. Countersignatory asks for no account and no key at either stage.